The official `claude-plugins-official` marketplace and a plugin author's own marketplace are the fallback places to find a plugin from Claude Code's deprecated `claude-community` marketplace. Use them in three cases: you sign in to Claude Code without a claude.ai account, the plugin isn't on claude.ai, or it doesn't sync. After installing the plugin from one of them, disable the community copy in your shell:

```bash
claude plugin disable <plugin>@claude-community
```